**Q: If my question goes beyond React Native itself, say token handling or broader design across Zoom products, where does the Zoom plugin send me?**

The `zoom-meeting-sdk-react-native` skill, which covers embedding Zoom meetings in React Native iOS/Android apps, names three related skills. `zoom-meeting-sdk` is the parent Meeting SDK hub. `zoom-oauth` handles auth flow and token management, so a token-handling question fits there. `zoom-general` is for cross-product architecture decisions, which fits your question about design across Zoom products.

The React Native skill is part of the partner-built Zoom plugin in Anthropic's GitHub repository anthropics/knowledge-work-plugins, a Claude plugin for planning, building and debugging Zoom integrations.